Everything at Mei's nonprofit already runs as functions on AWS, and she would like incoming Zoom events to be processed the same way. She asks whether Zoom's server framework has a piece for that.

According to the `rivet-sdk` skill in the partner-built Zoom plugin for Claude, it does. An AWS Lambda webhook processor for Zoom can be built with `AwsLambdaReceiver`, part of Zoom Rivet. Rivet is a Node.js framework that bundles Zoom auth handling, webhook receivers and typed API wrappers. The Lambda processor is one of the five high-level scenarios that the skill lists, with details in `scenarios/high-level-scenarios.md`. Lambda receiver patterns are also named in the skill's description as one of the things it is used for, and "rivet lambda" is among its triggers.